**Q: What safeguards does the claude-for-legal IP plugin have around citations, privilege and actually sending things?**

The README of the IP Counsel Plugin (`ip-legal`) describes three. First, citations are tagged by source, so you can tell which ones came from a research tool and which ones still need checking. Second, privilege markers are applied conservatively, with the stated aim that nothing waives by accident. Third, consequential actions are gated: filing, sending and executing all sit behind explicit confirmation. In practice, the plugin can draft a cease-and-desist letter for you, but sending it is a consequential action that waits until it has been explicitly confirmed.